Farah is adding a slider to her coding tool that lets users choose how hard Claude works on a task, and she does not want to offer a setting that the chosen model cannot take. The Claude API's beta Models API gives her the options per model.

In the response of `GET /v1/models`, `capabilities.effort` describes support for effort (reasoning_effort). Its `supported` boolean says whether the model supports effort at all, and separate entries cover each level: `low`, `medium`, `high`, `xhigh` and `max`, each with its own `supported` flag. Farah hides the slider when `capabilities.effort.supported` is false and otherwise builds it from the levels marked true. The `xhigh` entry can be `null`, so she tests for that before reading its flag.